A crossword-puzzle publisher has an editor tool written in C# and a puzzle generator written in Rust, and the maintainer wants to read the official Claude API client code for both before writing any requests by hand. Guessing at repository names led to a dead link ending in `c#`.

Anthropic's SDKs follow one naming pattern on GitHub: `https://github.com/anthropics/anthropic-sdk-<language>`. The suffix for C# is spelled out as `csharp`, which explains the failed guess. The two addresses the maintainer needs are these:

```
https://github.com/anthropics/anthropic-sdk-csharp
https://github.com/anthropics/anthropic-sdk-rust
```

Eight languages have an Anthropic SDK in total. Besides C# and Rust, they are Python, TypeScript, Java, Go, Ruby and PHP, with the suffixes `python`, `typescript`, `java`, `go`, `ruby` and `php`. If the publisher later adds a service in any of those, its SDK repository follows the same URL pattern.